**Q: I sized `max_tokens` to match the answer length I expected, but Claude Fable 5.1 at `xhigh` got cut off partway through. Doesn't that cap apply only to the visible reply?**

It covers more than that. Reasoning done before the reply and the reply itself count toward one shared limit, and hitting that limit before the reply finishes leaves you with a truncated response. At `xhigh` and especially `max` effort, Claude Fable 5.1 can think at length, sometimes drafting much of a long deliverable first. Set `max_tokens` high enough for the thinking plus the reply. You can also append a note to the user message that states the shared limit and asks the model not to draft the output twice.